The `handoff` skill in Anthropic's On-Call Kit (anthropics/oncall-kit) instructs Claude, after gathering the week's pages, alerts, code changes, metrics and lessons, to cross-reference them and look for orphans. An orphan is an item with no matching counterpart elsewhere: an alert with no thread, an entry in `lessons.md` with no incident, or a metric trending wrong with no alert. According to the skill, these orphans are usually the items that belong under "watch this week" in the weekly on-call handoff.